"Ask Link" is the AI tool in the Intralinks DealCentre AI MCP server, a Claude marketplace connector for DealCentre AI data rooms, that answers questions written in natural language. It draws only on the documents belonging to the deal in question, and its answers carry citations that point back to the underlying files.